A Safety Case is what an organization's own team reviews in a workspace configured for Enterprise Frontier Safeguards (EFS) on Claude Platform. The organization's team receives it in place of Anthropic's team. Every EFS workspace has Anthropic Human Review off at all times, so Anthropic's approved reviewers do not review what automated safety monitoring finds there.